**Reference: controls for handling a flagged agent**

The table lists the controls that an administrator uses when risk detection in Claude Managed Agents flags an agent. A finding is the record of what the agent did, and an agent's findings are grouped by session.

| Control | Where it is | What it does |
|---|---|---|
| **Review flagged agent** | The email | Opens the agent's findings. Selecting the risk on the **Risk detection** page is the alternative. |
| **Open session** | An opened transcript excerpt | Shows the whole session. |
| **Open agent** | Used when applying the fix | Lets you change the agent yourself. |
| **Show full prompt** | Under **Fix with Claude Code** | Displays the prompt for you to read. |
| **Open in** | Under **Fix with Claude Code** | Sends the prompt to Claude Code. |
| **Pause agent** | The page with the agent's findings | Stops the agent after you confirm. |
| **Resume**, then **Resume agent** | Used after the fix | Resumes the agent, with **Resume agent** as the confirmation. |
| **Dismiss session** | The menu (⋯) on the session's row | Dismisses a flag that is a mistake. |

Two rows have lasting effects. A dismissal can't be reversed. A pause ends the sandboxes of all the agent's sessions, and they stay gone after the agent resumes.

The pause controls wrap around the repair work. Pause first, then apply the fix and update the existing sessions, and resume as the final step.